**Worked example: four paths, one project root**

An agent built on the Claude API with the Anthropic Python SDK runs from `/home/dev/app` and offers Claude a `write_file` tool with string arguments `path` and `contents`. Its manual loop iterates the events of `client.messages.stream(...)`, then calls `stream.get_final_message()` while still inside the `with` block. The turn stops with `tool_use`, and `response.content` holds four `tool_use` blocks, each with `block.id`, `block.name` and `block.input`. Every input is validated and matches the schema.

That match says nothing about where a write would land, because the path is model output and cannot be trusted. Each one goes through this test:

```python
from pathlib import Path

ROOT = Path.cwd().resolve()          # /home/dev/app
target = (ROOT / args["path"]).resolve()
inside = target.is_relative_to(ROOT)
```

- `notes/plan.md` resolves to `/home/dev/app/notes/plan.md`. It is inside the root.
- `../other/setup.cfg` resolves to `/home/dev/other/setup.cfg`. The `..` climbed out.
- `/tmp/out.txt` is absolute and resolves to a location outside the root.
- `cache/data.txt`, where `cache` is a symlink to `/var/cache/shared`, resolves outside as well, though the string looks harmless.

Only the first call executes, and it receives the resolved location through `run_tool(block.name, {**args, "path": str(target)})`, with `run_tool` being the application's dispatcher and `args` being `block.input`. The other three are stopped before any write and answered like this:

```python
{"type": "tool_result", "tool_use_id": block.id, "is_error": True,
 "content": "path escapes the project root"}
```

All four blocks get a result. The loop appends `{"role": "assistant", "content": response.content}` and follows it with one `{"role": "user", "content": tool_results}` message containing the success and the three errors together.